**Handing a stored PDF to Claude from Python**

A sailing school's chatbot must explain a long harbor regulations PDF. The developer has already stored the PDF with the Claude Platform Files API, which keeps uploads for use in Messages API requests, but is unsure where it goes in the request.

An uploaded PDF or text document travels inside the user message as a `document` content block. Its `source` has type `"file"` and carries the `file_id`, the ID returned by the upload:

```python
response = client.messages.create(
    model="claude-opus-5-6",
    max_tokens=16000,
    messages=[{
        "role": "user",
        "content": [
            {"type": "text", "text": "What are the speed limits near the docks?"},
            {
                "type": "document",
                "source": {"type": "file", "file_id": uploaded.id},
                "title": "Harbor Regulations",
                "citations": {"enabled": True}
            }
        ]
    }],
)
```

Here `uploaded` is the object that `client.files.upload()` returned. Both `title` and `citations` are optional, so the block also works with only `type` and `source`.